# deploymentMode and disableDeploymentModeChooser

`deploymentMode` set to `3p` keeps users in a Claude Desktop on 3P deployment (Claude Desktop on a third-party provider) that is managed with MDM (device management) or a bootstrap server. It needs Claude Desktop 4.16336.0 or later and goes in the managed profile that sets the provider or bootstrap keys. Until every device has updated, admins also set `disableDeploymentModeChooser` to `true` in that profile and, with a bootstrap server, in the server's response. Don't set either key on devices that use the Enterprise Admin Console.